Instructions for Claude in a Claude Tag Slack channel add up: the text of each settings level that sets them is joined, so more than one level can be behind the result. To report this, the public beta Anthropic Terraform provider returns all contributing levels, broadest first and in joining order, or an empty list if none contributes. The attribute is `sources.instructions` in the `anthropic_beta_claude_tag_slack_channel` data source, typed as an Attributes List, while members such as `sources.model` are single Attributes objects.

```text
sources.instructions  (Attributes List)
sources.model         (Attributes)
```